On current models, cache reads usually do not count toward an organization's input-token limit in the Claude API. The beta workspace rate limits reference gives the reason: that organization limit usually has a rate limiter type which leaves cache reads uncounted. The type in question is `input_tokens_per_minute_cache_aware`, as distinct from `input_tokens_per_minute`, which counts every input token.